**In the KMS Create key wizard, I figured I'd add Anthropic under "Other AWS accounts" and select myself as key administrator. Is that how Claude CMEK gets access?**

No, leave those screens empty. For a Claude customer-managed encryption key (CMEK), you select no key administrators and no key users, and you add nothing under **Other AWS accounts**. The CMEK key policy handles both needs: it gives your AWS account full admin control and grants Anthropic's IAM role the access it requires.

That policy goes in at the **Edit key policy** step. Click **Edit**, overwrite the entire policy shown with your CMEK key policy, click **Next**, and then click **Finish** on the review step.